**Q: If nobody's typing to a deployed agent, where does its instruction live? I expected a `prompt` string on the deployment.**

The sample Managed Agents deployment object has no `prompt` field. The instruction sits in `initial_events`, an array of events. Initial events are one of the things a deployment binds to an agent so it can run autonomously. The example response from the Claude API's beta Unpause Deployment endpoint holds one event:

```json
"initial_events": [
  {
    "content": [
      {
        "text": "Compile yesterday's orders into report.md.",
        "type": "text"
      }
    ],
    "type": "user.message"
  }
]
```

The event's `type` is `user.message`. Its `content` is an array of blocks rather than a bare string, and this block has `"type": "text"` with the wording in `text`.